Getting the words "Hello, Claude" into a Messages API request takes a plain map in four Anthropic SDKs: PHP, Ruby, TypeScript and Python. The map sets `role` to `user` and `content` to the text, as in PHP:

```php
messages: [['role' => 'user', 'content' => 'Hello, Claude']],
```

Three other SDKs use helpers. Java's params builder has `.addUserMessage("Hello, Claude")`. Go makes a text block with `anthropic.NewTextBlock("Hello, Claude")` and passes it to `anthropic.NewUserMessage`. C# creates `new UserMessageParam { Content = "Hello, Claude" }`.